A design studio wants Claude to lay out proposals with the house templates. Amara, its only developer, has put 700 small template files and some large sample images into one folder, and she wants her MCP server to hand that folder to Claude.

The MCP Skills extension fits this job. A skill is a folder with a `SKILL.md` file and supporting files, and the server lists each file once in the `resources` array of the skill's `skills/list` entry. Each skill served this way is limited to 512 files and 16 MiB.

Amara's 700 files exceed the file count, so she splits them into two skills, one for proposals and one for invoices, and removes sample images until each folder is within 16 MiB. `SKILL.md` counts among the listed files. The two skills sit comfortably inside the separate per-server limit of 100 skills and 512 KiB for the list.